**Q: Two of my documents say different things about the same entity. When Claude merges them into one knowledge-graph profile, how do I tell it which to go with?**

State a tie-breaking rule in the prompt. The entity summarization step of the Claude Cookbook guide "Knowledge graph construction with Claude" pools excerpts from every document that mentions an entity, and its prompt tells Claude to resolve any contradictions "by preferring the most specific claim". The sentence reads:

```
Write a 2-3 paragraph factual summary synthesized from the excerpts, resolving any contradictions by preferring the most specific claim.
```

Specificity is the criterion that the instruction names for choosing between conflicting statements. The guide runs this step on `claude-sonnet-5-5` and leaves high-volume extraction to `claude-haiku-5-5`, assigning Sonnet the resolution and summarization work because those stages involve weighing conflicting evidence across documents.